**Which fields Canopy's full-text search covers**

Summary, description and comments are the three parts of an issue that full-text search is meant to reach, and MiniSearch is the tool named for the job. For structured lookups there is a JQL-like query language, with expressions such as these:

```
type = Bug
text ~ "search term"
```

Filters can be saved and exported for sharing, and recent searches are kept in a history. These requirements belong to Canopy, the JIRA-like application specified in `prompts/canopy/BUILD_PLAN.md` in the archived repository anthropics/riv2025-long-horizon-coding-agent-demo.